**I work on agents, and hallucination is my first worry with anything touching bank accounts. What has Rocket Money reported about Rowan making things up?**

Chase Adams, Rocket Money's VP of AI Engineering, said in Anthropic's case study that the company had not seen a meaningful pattern of hallucination, meaning the model inventing information, in Rowan, its financial agent built on Claude. His words were: "We haven't had any meaningful hallucination patterns, and when someone thinks they've found one, it usually turns out to be a data problem, not the model making something up." This is Rocket Money's own account, drawn from Rowan's beta users, and the case study summarizes it as near-zero hallucinations. Adams said "usually," so he was describing where most suspected cases led when traced, which was the underlying data.